A platform engineer is moving his team's ticket bot to a new machine, and the generated file that lists its agent and environment IDs didn't come along. He needs to know where the program looks for those IDs and whether another way exists to supply them.

In the Linear × Claude Managed Agents quickstart from the anthropics/claude-quickstarts repository, the lookup lives in `src/resources.ts`. It reads the agent and environment IDs from `claude-lock.json`, the lockfile that `ant apply` writes when it creates those two resources. Where the lockfile has no entry, `src/resources.ts` falls back to `CLAUDE_*_ID`.

The order is worth remembering when he debugs. An entry in `claude-lock.json` is used first, and a `CLAUDE_*_ID` value comes into play only where that entry is missing.